Detaching a Claude Tag Bundle removes exactly one attachment, called a Bundle target. A Bundle is a named set of access, such as connectors and repositories, and it can be attached in several Slack channels or workspaces. Any other attachment keeps giving Claude the Bundle's access. For example, a Bundle detached from a channel remains available there if it's also attached to the channel's workspace. The Claude Tag API is a beta for Claude Enterprise organizations only.